The YAML frontmatter in a Claude skill's SKILL.md file is a block of fields set between --- delimiters, and two of those fields are required. The name field is written in kebab-case, lowercase words joined by hyphens. The description field says what the skill does and when to use it, and includes specific trigger phrases. Anthropic's Complete Guide to Building Skills for Claude shows this template:

```yaml
---
name: skill-name-in-kebab-case
description: What it does and when to use it. Include specific trigger phrases.
---
```